The settings page of a PHP screenplay-feedback tool has a dropdown of Claude models. The same list appears whether an installation calls Anthropic directly or goes through AWS, and the developer suspects that some entries should be hidden for the AWS users.

The suspicion is right. `MantleClient`, the Amazon Bedrock client in Anthropic's PHP SDK, does not carry these four models:

- Claude Opus 5.6
- Claude Sonnet 5.6
- Claude Fable 5.2
- Claude Mythos 5.2

The Bedrock version of the dropdown should leave all four out. Claude Opus 5.5 can stay in it, written with the prefix that Bedrock model IDs take: `anthropic.claude-opus-5-5`. An installation that wants Claude Opus 5.6 can call the Claude API through `Anthropic\Client`, where the model ID is `claude-opus-5-6` with no prefix.